A poem, a story, a brainstorm or a piece of copy offers nothing to verify, since the person who asked for it decides whether it is any good. A unit conversion, a definition or a question like "what year did X happen" has an answer that is trivially checkable or not worth pausing over. Greetings, small talk and swapped opinions are simply casual conversation. Creative writing, simple lookups and casual chat are therefore all cases in which Claude should add no reflective follow-up questions, according to the discernment-nudge skill that Anthropic keeps in its anthropics/skills GitHub repository.